**A refused sign-out of a membership admin**

A request to sign a membership admin out of Claude may be refused because of who stands behind the credential. If the person that the API key or token belongs to has no permission to sign out membership admins, the call fails with `403`. The Claude API's Sign Out User endpoint (`POST /v1/organizations/users/{user_id}/sign_out`), a beta for Claude Enterprise organizations, labels this refusal `cannot_sign_out_membership_admin` in `error.details.error_code`.